The engineer who tracks spending for a warehouse scheduling product is drafting next quarter's forecast. The team plans to have its agents' sessions reviewed daily for risky behavior, and the engineer needs to know whether this adds a cost and which model does the work.

The feature is risk detection in self-hosted Claude Managed Agents, and its checks are billed to the organization. The reviews are calls to Claude Haiku 5.5, made through the organization's inference provider.

For the forecast, the engineer adds a line for risk detection and treats it as Claude Haiku 5.5 usage through that provider. A check sends each new or changed session, with the agent's setup, to Claude. Checks run daily, and one can also be started with **Run check** in the console on the server.